**The system under test: what an eval score refers to**

Every eval score is a statement about one particular system. For an application on the Claude API, that system has three parts that can drift unnoticed: the model that answered, the configuration around it, and the eval's own materials.

The first part is the serving model. The name in the request states what was wanted, while the `model` field in the response states what served it. A harness reads that field on a smoke case (a quick trial request) and then asserts it on every call. One kind of difference is acceptable, namely the documented resolution of an alias to its snapshot. Anything else, such as a provider fallback or a capacity reroute, should fail the attempt loudly. A number produced by the wrong model measures nothing, and a silent substitution may leave no other trace. If the provider makes usage or billing records available, a single cross-check of the aggregate against them is also called for.

The second part is configuration. Five things are diffed between the eval and what actually ships: the system prompt, the tool definitions, the model version, the sampling parameters and the scaffolding. The runner must also call the application's real entry point. A call rewritten for the eval silently measures a different setup, however faithful the copy appears.

The third part is the eval itself as it exists over time. Reproducibility requires pinned dependencies, a specified environment, and a case set that is versioned together with its grader, the function that turns an output into a score. When the grader changes, scores from before the change cannot be compared with scores from after it.